**Budget arithmetic: how far a doubling retry climbs in TypeScript**

Suppose a report generator built on the beta tool runner in the Claude TypeScript SDK starts with `max_tokens: 1500` and doubles the budget each time a response is cut off. `client` is an `Anthropic` instance and `getWeatherTool` is a tool defined with the SDK helpers.

```typescript
const runner = client.beta.messages.toolRunner({
  model: "claude-opus-5-6",
  max_tokens: 1500,
  max_iterations: 10,
  tools: [getWeatherTool],
  messages: [{ role: "user", content: "Write a weather report for ten European capitals." }]
});

const MAX_TOKEN_CEILING = 8192;

for await (const message of runner) {
  if (message.stop_reason === "max_tokens") {
    const current = runner.params.max_tokens;
    if (current >= MAX_TOKEN_CEILING) {
      break;
    }
    const doubled = Math.min(current * 2, MAX_TOKEN_CEILING);
    runner.setMessagesParams((params) => ({ ...params, max_tokens: doubled }));
  }
}
```

If every attempt is truncated, the budgets run 1500, 3000, 6000 and then 8192, because `Math.min` trims 12000 to the ceiling. A truncation at 8192 triggers the `break`.

Each attempt is a true resend. After the loop body returns, the runner sees that `setMessagesParams()` flagged the state as modified, so it skips its automatic append and the cut-off message is discarded. The next request repeats the same turn with the larger budget.

The `if` matters as much as the arithmetic. State changes only on truncated turns, so tool-call turns are still appended automatically and a turn with no tool calls still ends the loop.

`max_iterations: 10` is a second, independent bound on the loop. Python spells it `max_iterations=10`, C# and PHP use `maxIterations`, Java uses `.maxIterations()`, and Go uses `MaxIterations`.